A prompt for Claude's sample Clinical Trial Protocol skill should name three things: the drug, the condition and the planned primary endpoint. An example opening, with placeholders for the team to fill in:

```
Use the Clinical Trial Protocol skill to draft a Phase 2 protocol for [drug] in [condition] from the attached files. Follow our template and save the draft as a Word document.
```

The endpoint follows in the next line of the prompt, which begins "Our planned primary endpoint is [endpoint]."